Finding the ten Zoom Video SDK sessions that consumed the most participant-minutes in a month needs a descending sort followed by a slice. Participant-minutes, the Video SDK billing unit, add up how long each participant spent in a session. With the month's usage held in `usage`, the expression is:

```javascript
usage.sessions.sort((a, b) => b.participantMinutes - a.participantMinutes).slice(0, 10)
```

This expression fills the `topSessions` field of `getUsageDashboard()`, the dashboard sample in the Zoom plugin's Minutes Calculation for Billing guide in the GitHub repository anthropics/knowledge-work-plugins.